**Q: I'm writing a client wrapper for Create External Storage and want to handle each 400 separately. What's the full set of endpoint-specific codes?**

The Claude API's beta `POST /v1/organizations/external_storage` endpoint has six codes with HTTP status 400, each delivered in `error.details.error_code`:

- `access_transparency_required`
- `grant_required`: Anthropic hasn't approved External Storage for the organization, the Workspace or the bound user profile.
- `organization_not_eligible`: the feature isn't offered to the organization.
- `provider_not_allowed`: the request can't use External Storage on this cloud provider.
- `unsupported_region`: `provider_config.region` isn't a region where External Storage is available.
- `user_profile_not_found`

Keep a default branch as well, since the general HTTP errors that any method can return apply here too.